**New to Claude Managed Agents and copied a Go example that sets a policy called `auto`. What does that commit my code to doing?**

It commits you to answering approval requests. Under the `auto` permission policy, available in Go SDK 1.72.0 and later, a tool call made by the agent can pause and wait for your approval. The place where your application responds is the event loop that streams the session's events, so that loop needs a path for paused calls in addition to whatever else it does with events. What you answer depends on who is present. If a person is watching, the decision can be theirs. If the run is unattended, answer `deny`. Never write the loop so that it sends `allow` to every paused call.